**What upgrading to PHP SDK 1.0.0 brings**

Upgrading to 1.0.0 of the Anthropic PHP SDK (`anthropic-ai/sdk`) puts an application's requests on Claude API version `2026-10-21`. No earlier release of the library uses that API version. The two numbers identify different things: 1.0.0 is the version of the PHP package, while `2026-10-21` is the API version that the package's requests use.